# Reading `kubectl` output for `runc` sandboxes in self-hosted Claude Managed Agents

One Kubernetes object, the RuntimeClass, determines both the runtime of a sandbox pod and the nodes where it can run. To use `runc`, the standard container runtime, you create a RuntimeClass for it and name the class in the sandbox values file. Verifying the setup therefore means inspecting the class and then inspecting a pod that uses it.

Run a session first, so that a sandbox starts and there is a pod to list. Then run both commands:

```bash
kubectl get runtimeclass runc
kubectl -n cma get pods -l anthropic.com/role=sandbox \
  -o custom-columns=NAME:.metadata.name,RUNTIME:.spec.runtimeClassName,NODE:.spec.nodeName
```

The first command describes the class, and its handler should be `runc`. The second looks in the namespace `cma` for pods labeled `anthropic.com/role=sandbox` and prints three columns:

| Column | Pod field | Expected value |
|---|---|---|
| `NAME` | `.metadata.name` | The session's pod |
| `RUNTIME` | `.spec.runtimeClassName` | `runc` |
| `NODE` | `.spec.nodeName` | One of your sandbox nodes |

The `NODE` column ties back to a label. Every sandbox node carries `cma.anthropic.com/sandbox-node=true`, and the class picks those nodes through `scheduling.nodeSelector`:

```yaml
scheduling:
  nodeSelector:
    cma.anthropic.com/sandbox-node: "true"
```

This excerpt omits the `tolerations` entry that the full `scheduling` block also holds. Read `NODE` as carefully as `RUNTIME`. Under `runc`, agents' commands share the node's kernel, and a flaw in it can give an agent control of the node and every pod there, so the name shown must belong to a node reserved for sandboxes.